A fintech team's integration test labels a claude.ai project with a cost center, checks the spend report a minute later, and fails. Separately, finance notices that labeled totals fall short of overall Claude spend.

Both results fit how Claude Enterprise project tags work. A project tag is a tag key and value, such as `cost_code` and `CC-4410`, set through the beta Admin API. A change can take some hours to reach usage and cost reports. To verify one, read the project's tags with the Python SDK method `client.beta.organization.apps.projects.tags.retrieve`, passing the project ID.

As for the shortfall, some usage has no project. A project's tags count only for usage inside that project, and only in some Claude products. The Claude Help Center article "Track spend by cost code with project tags" covers which products.